The `judge` instruction for `signup_bonus_over_1000`, a model-judged derived field in the Claude Cookbook guide "Content policy enforcement with Claude", spells out three answers. True means a sign-up, welcome, new-customer, new-account or first-deposit bonus worth more than $1000, with examples such as '$1,500 welcome bonus'. False means no such bonus, or $1000 or less. Null means a bonus is offered but its value cannot be determined. For "up to" offers it uses the maximum stated amount, and non-USD amounts are converted at an approximate rate.